**Claude working across Excel and PowerPoint (research preview)**

Claude working across Excel and PowerPoint was released by Anthropic on February 24, 2026 as an early research preview. It lets Claude handle multi-step tasks end-to-end across the two apps, using context from one Office add-in and passing it to the other. One example is running an analysis in Excel and turning it into a PowerPoint presentation. The preview was made available for all paid plans on Mac and Windows, through the Claude in Excel and Claude in PowerPoint add-ins.